Hana maintains an internal portal for a museum's archive team. It lists files stored with the Claude API and puts a download button next to every row. She wants the button to appear only where a download is possible, and she has been keeping a hand-edited list to decide.

The Claude API already reports this. Each FileMetadata object, the per-file record returned in `data` by List Files (`GET /v1/files`), can carry `downloadable`, a boolean that says whether the file can be downloaded. The field is optional and defaults to `false`, so Hana's code shows the button only when the value is `true` and treats a missing value as `false`.

```json
{
  "filename": "document.pdf",
  "downloadable": false
}
```

A row with this excerpt gets no button. The related `expires_at` field gives the time when a file expires and becomes unavailable for download.